Matching on `claude_project_id` is the Claude Compliance API fallback for two `project_ids[]` rejections on `GET /v1/compliance/apps/sessions/remote`: a classic project's ID, and projects holding more than 5,000 sessions together. List remote (cloud-run) sessions without the filter, then select in your own code. In Python, with the listed sessions in `sessions` and the wanted project IDs in `wanted`:

```python
matched = [s for s in sessions if s.get("claude_project_id") in wanted]
```

The result can be incomplete, because the list without `project_ids[]` leaves out some sessions.